A developer using Claude Fable 5.2 who wants 300k output tokens will not find that model among those listed for the option. The listed models are Claude Opus 5.5, Opus 5, Opus 4.8, Opus 4.7, and Opus 4.6, Claude Sonnet 5.5, Sonnet 5, and Sonnet 4.6, and Claude Haiku 5.5. For those nine, output of up to 300k tokens is a beta capability of the Message Batches API, enabled with the header `output-300k-2026-03-24`.